**Deciding whether to catch errors in an Agent SDK tool handler**

The test is whether the bare exception text gives Claude enough to act on. After a custom tool fails in the Claude Agent SDK, retrying, switching to another tool, and explaining what went wrong are all open to Claude, however the error was delivered. When the raw message falls short, the developer should catch the exception inside the handler and return a composed error result, flagged with `"is_error": True` in Python or `isError: true` in TypeScript.